**Letting Claude act in Microsoft 365, or keeping it read-only**

An administrator can give Claude just some actions through Claude Desktop's local Microsoft 365 connector, because a write tool shows up only when its own scope is listed: a subset of write scopes yields a matching subset of tools. Granting one takes two steps, listing it in the connector entry and consenting it on the app registration. Without write scopes the connector only reads, and removing them later returns it to that state. The list lives in the entry's `scope` field.